# Improving results when a code grader checks the output

A code grader expects a response that contains only the requested code type, with no explanations, and that parses as the intended language. To improve results against those criteria, a prompt sent to Claude should spell out both the permitted formats and the absence of extra text:

```
* Respond only with Python, JSON, or a plain Regex
* Do not add any comments or commentary or explanation
```

These two lines are examples of specific output format instructions, the prompt-clarity step in code-based grading.